**Gateway address: network access for Claude Code on Claude for Government**

The gateway address is the Claude for Government endpoint that the Claude Code command-line tool (early access) connects to. Claude Code must be able to reach it over HTTPS on port 443. A second network requirement concerns the user's browser, which must reach the same sign-in hosts that Claude Desktop needs.